Adding Bitmovin Analytics / Observability tracking to a video player means integrating the Bitmovin Observability (Analytics) collector. The Claude marketplace listing for the Bitmovin plugin describes a skill for doing this in any video player, on any platform, whenever a developer asks for it. That skill is `bitmovin-observability-collector-integration`.